Ratings, financials, key rating drivers, research, and deal insights can all be queried directly within an AI workflow through one plugin offered for Claude, according to that plugin's marketplace listing. The plugin is Fitch Solutions, which draws on Fitch Ratings, CreditSights and BMI content and is listed in the Claude marketplace.